Two or three components that fit together coherently are the suggested number for an AI Fluency assignment. The educator adapts each one until it feels natural in the course and checks that both the students and the educator can manage the workload. This advice on selecting components comes from "Assignment Architecture," an exercise in the Teaching AI Fluency course on Claude Academy.